**How to troubleshoot the TinyFish plugin and report a problem**

The TinyFish plugin for Claude has eight components. Six do or direct web work: `tinyfish-authenticated`, `tinyfish-automation`, `tinyfish-browser`, `tinyfish-monitor`, `tinyfish-research` and `tinyfish-web`. The remaining two, `doctor` and `feedback`, deal with TinyFish itself, and they are the ones to use when something goes wrong.

**1. Diagnose the setup with `doctor`.** This component both diagnoses and repairs a TinyFish setup. Its scope covers three areas: MCP registration, auth and connectivity.

**2. Know where the config checks come from.** TinyFish has a CLI, its command-line tool, and that CLI has a doctor of its own. The plugin's `doctor` component runs the CLI's doctor to perform the config checks.

**3. Decide what there is to report.** The `feedback` component files structured feedback about TinyFish. It handles several kinds:

- bug reports
- setup steps that were confusing
- features that are missing
- a diagnostic report from doctor

**4. File it with `feedback`.** The component delivers the report by creating a GitHub issue, and the repository that receives it is `tinyfish-io/tinyfish-cookbook`.

The two components connect at the diagnostic report. Because a doctor report is one of the things `feedback` can file, the results of a setup check can become the subject of the GitHub issue.